**Reference: The 19 Tools of the Taplio Plugin for Claude**

The Taplio plugin, found at claude.com/marketplace/plugins/taplio on the Claude marketplace, lets a user run LinkedIn by talking to Claude. Taplio presents it as a way to schedule content, draw inspiration from a database it describes as holding 5M+ viral posts, and receive analytics as plain answers. The plugin gives Claude 19 tools, which can be sorted by name into three groups.

**Drafts (8 tools).** The largest group deals with posts in draft form:

```
create_draft
get_draft
list_drafts
update_draft
delete_draft
schedule_draft
unschedule
publish_draft
```

Seven of these names contain the word "draft", and `unschedule` is the exception.

**Media (5 tools).** Every name in this group contains the word "media":

```
attach_media_from_url
create_media_upload_url
upload_media
list_media
pick_media
```

**Analytics, posts, account and inspiration (6 tools).** The remaining tools are:

```
get_analytics_overview
get_post_analytics
get_post
list_posts
get_me
search_inspiration
```

Two of the six carry "analytics" in their names. Another two, `get_post` and `list_posts`, parallel `get_draft` and `list_drafts` in the first group. The last two are `get_me` and `search_inspiration`.

Eight draft tools, five media tools and six others add up to the total of 19. A user does not have to name these tools in a request, since Taplio says that the user asks in plain language and Taplio does the work.